**Q: What's MCP error -32001?**

In SEP-2243 (HTTP Header Standardization for Streamable HTTP Transport, an MCP proposal created 2026-02-04), `-32001` is the JSON-RPC error code named `HeaderMismatch`. An MCP server MUST return it when it rejects a request because of a header validation failure. It means that the HTTP headers, such as `Mcp-Method` or `Mcp-Name`, do not match the corresponding values in the request body, or that required headers are missing or malformed. The number falls in the range JSON-RPC leaves for implementation-defined server errors, `-32000` to `-32099`, and the rejection carries HTTP status `400 Bad Request`.

Because the SEP has reached Final status and does not reflect later protocol changes, confirm the code against the current MCP specification.